Your Anthropic account team handles access requests for self-hosted Claude Managed Agents, the version of Managed Agents that runs on your own server. Contact that team to ask for access. People who belong to a Claude Console organization that already has access have a different step: they sign in to the Claude Console at https://platform.claude.com and switch to that organization.